Jonas has just edited his settings so Claude Code should go through his university lab's Google Cloud project, but he has no evidence that the change took effect.

For Claude Models on Google Cloud (Anthropic managed), the Claude API that Anthropic runs through a customer's project, Claude Code v2.1.307 or later offers a two-part check.

First comes the provider. Jonas starts `claude` in his shell and types `/status` at the prompt. The `API provider` line should contain `on Google Cloud`. In a CI job the equivalent is:

```bash
claude auth status --text
```

Second comes access. Once the line looks right, he sends any prompt, or in CI runs:

```bash
claude -p "hello"
```

A reply shows that both his credentials and his IAM role work. If `on Google Cloud` is missing or an error appears, the provider setup needs troubleshooting.